**If I change revenue with the deck-refresh skill, growth rates don't get recalculated unless I say so, correct?**

Correct. The deck-refresh skill in Anthropic's pitch-agent plugin tells Claude not to recalculate derived numbers unless asked. Derived numbers are figures computed from others, such as growth rates and share percentages. During Phase 1, while gathering the new data, Claude is told to ask whether you want these recalculated or left alone when an underlying figure like revenue moves. The skill notes that most decks have something like "+15% YoY" baked in somewhere that is now stale, and it treats the decision to touch such figures as a judgment call for the user to make, not Claude.